**Claude Opus 4.1 on Bedrock: still available, and what's the tool prompt size?**

Claude Opus 4.1 is retired except on Bedrock and on Claude Models on Google Cloud (Google managed). With at least one tool provided, the system prompt that is added automatically to enable tool use is 313 tokens when `tool_choice` is `auto` or `none`, and 315 tokens when it is `any` or `tool`.

Claude Opus 4 and Claude Sonnet 4 have the same 313 and 315 counts, but their exception is narrower: both are retired except on Claude Models on Google Cloud (Google managed). For all three models, these counts leave out the tool definitions and the `tool_use` and `tool_result` blocks.